**Lab notebook: a pulley-system training module built with Claude Opus 5.6**

*Monday.* I described a four-pulley hoist to Claude Opus 5.6 through the Claude API and asked for an animated explainer for new technicians. Claude Opus 5.6 makes 3D scenes, simulations, and animated explainers by writing code, so what came back was a program to run. Reasoning about how physical parts fit and work together is also among its capabilities, and I used that to discuss how the rope passes through each wheel.

*Tuesday.* The reply mentioned the model's own speed, although my request had no system prompt at all. The cause is a short note that the API adds to the system prompt to tell Claude Opus 5.6 roughly how fast it writes. The note arrives with or without a system prompt of mine, and no request parameter switches it off. The model might bring up its speed or repeat the note.

*Wednesday.* The time estimate in the plan was no use for our team calendar. Claude Opus 5.6 derives rough estimates from that writing speed, and when I hand it a task, the figure usually assumes that the model does the job. Its plans might also omit timelines and waiting periods, such as those of a rollout. I asked again: "Give me a timeline. Two technicians will review the animation, and our trainer will roll it out."

*Thursday.* I tried `display: "titles"` in our internal viewer. With that setting, Claude Opus 5.6 can stream short titles naming what it's working on, which the viewer shows as progress. These thinking titles are in beta on Claude 4 and later models. They come in place of the thinking summary, so the summary panel isn't needed in this mode.